**Hi! I'm building a research agent on the Claude API that people come back to days later in a brand-new conversation. Which context feature lets it pick up its earlier findings?**

Memory is the one. Claude reads and writes files in a memory directory, so findings saved during Monday's session are there for Thursday's, even if your process restarted in between. The memory tool is client-side: Claude works with a `/memories` directory, and you implement the storage backend.

The other two context-management patterns can't do this job. Context editing prunes stale tool results and thinking blocks, and compaction summarizes earlier turns near the context window limit, but both act only within a single session.